**How to fetch the newest or a specific skill version with curl (Claude API)**

These steps call the Claude API's Get Skill Version endpoint, `GET /v1/skills/{skill_id}/versions/{version}`, from a shell against api.anthropic.com. The endpoint returns a single version of a skill.

1. Put your API key in `ANTHROPIC_API_KEY` and the skill's identifier in `SKILL_ID`.

2. Decide which version you want. To get whatever is most recent, set `VERSION` to the literal `latest`. To get one particular version, set it to that version's ID.

3. Send the request, passing the key as a bearer token in the `Authorization` header:

```bash
VERSION=latest

curl https://api.anthropic.com/v1/skills/$SKILL_ID/versions/$VERSION \
    -H 'anthropic-version: 2026-10-21' \
    -H "Authorization: Bearer $ANTHROPIC_API_KEY"
```

4. Check whether your client sends the `skills-2025-10-02` beta header before you adapt this command. The command above does not send it, so version IDs are the right way to name a specific version. When the beta header is present, the last path segment identifies a version by its Unix epoch timestamp rather than by version ID, with a value such as "1759178010641129".

Choosing between `latest` and a version ID changes what repeated calls do. A script that asks for `latest` follows the skill's most recent version, so its result can differ after a newer version exists. A script that names a version ID asks for that same version on every run.